# Briefing: questions and answers on the Coralogix plugin

**What is it?**
Coralogix is a plugin for Claude whose stated purpose is exploring and debugging Coralogix observability data from within Claude. Its listing introduces it with the words "Bring Coralogix into your AI workflow."

**Where is it listed?**
The plugin appears in the Claude marketplace at claude.com/marketplace/plugins/coralogix, where the page carries an "Add to Claude" link.

**What benefit does the listing claim?**
By the listing's account, users spend less of their time jumping between tools and more of it understanding what their telemetry is telling them.

**How many tools does it have?**
Sixteen are listed.

**What are they called?**
In the order that the marketplace page gives them, the tools are:

1. `get_alert_event_details_v1`
2. `read_dataprime_intro_docs_v1`
3. `get_logs_v1`
4. `get_traces_v1`
5. `get_schemas_v1`
6. `list_incidents_v1`
7. `get_incident_details_v1`
8. `metrics__list_v1`
9. `metrics__metric_details_v1`
10. `metrics__range_query_v1`
11. `read_metrics_guidelines_v1`
12. `read_rum_log_intro_docs_v1`
13. `read_rum_sdk_docs_v1`
14. `get_datetime`
15. `manage_alerts`
16. `manage_parsing_rules`

**Do all the names follow one pattern?**
They do not. The first thirteen end with `_v1`, and the last three have no such suffix. The opening words vary as well: six names begin with `get_`, four with `read_`, three with `metrics__`, two with `manage_` and one with `list_`, which adds up to the 16 tools of the Coralogix plugin.